Classifiers are the automated safety checks that Claude Opus 5.6, Opus 5.5 and Opus 5 run on every user request. Their review is not limited to the latest message. It covers everything that the model reads, including memory, content from connectors, web search results and files. As a result, content that the user never typed can trigger a fallback, in which Claude re-runs the request on a less capable model.